**Q: I assumed our AI use policy is only about the Claude chat app. Our two developers use Claude Code, so they're outside it, right?**

They shouldn't be. On Team and Enterprise plans alike, developers who work in Claude Code should sign in to it with your organization's Claude account. That brings their work under the AI use policy, so the policy reaches developers and not just the people using chat. If you want more than a request to your developers, IT can use Claude Code managed settings to restrict logins to your organization. In practice, ask both developers to log in with the organization's account, then have IT apply the restriction.